A nurse, a physician, a pharmacist, a social worker and a CDL holder work in different fields, but each holds a license and each can end up facing a state licensing-board matter. Those five kinds of professional, along with other licensed professionals in the same position, are the intended audience of BoardWise, a read-only educational MCP server listed as a plugin on the Claude marketplace.